**First time with Claude Managed Agents here! How do I set up a place for my agent to run in Python, where it can still download libraries?**

You need a cloud environment, which is the sandbox configuration for your sessions. With the Python SDK, in the Managed Agents beta:

```python
environment = client.beta.environments.create(
    name="python-dev",
    config={
        "type": "cloud",
        "networking": {"type": "limited", "allow_package_managers": True},
    },
)

print(f"Environment ID: {environment.id}")
```

Networking here is `limited`, with package managers permitted, so the sandbox can get to the package registries and code hosts. Any further host the agent needs must be listed in `allowed_hosts` inside `networking`. Pick a `name` that is both unique and descriptive, since that is how you will distinguish one environment from another later.